# The two templated files of a matter: `matter.md` and `history.md`

In the AI Governance plugin (`ai-governance-legal`) of Anthropic's claude-for-legal repository, the matter-workspace skill gives each client matter its own folder and supplies templates for two of the files inside it.

The first, `matter.md`, describes the matter. It opens with a work-product header, which differs by role and follows the plugin config's `## Outputs`. Four fields come after the title:

```markdown
**Slug:** [slug]
**Opened:** [YYYY-MM-DD]
**Status:** active
**Confidentiality:** [standard / heightened / clean-team]
```

Six sections follow: Parties, Matter type, Key facts (2–5 sentences), Matter-specific overrides, Related matters and Notes on confidentiality.

"Matter-specific overrides" records any deviation from the practice-level playbook that applies to this matter and only this matter. The template's sample entries concern a limitation-of-liability (LoL) cap, tone and governing law; one reads "Governing law: must be English law, not Delaware."

"Notes on confidentiality" is used when a matter is heightened or clean-team. It states why the matter has that level and who may see the matter files. It also states whether cross-matter context, meaning reading files across matter folders, is permissible even if that setting is globally on.

The second file, `history.md`, is an append-only event log with the most recent entry at the top. The skill seeds it with one dated entry:

```markdown
## [YYYY-MM-DD] — Matter opened

Intake completed. Slug: `[slug]`. Status: active.
```

A further line in that entry holds any initial context worth preserving beyond what `matter.md` contains.